**Reaching a plugin's MCP server or a separate authorization server that demands a certificate**

Suppose an MCP server is declared only by a plugin, or an authorization server sits on another host, and it insists on a client certificate. The fix in both cases is a gateway or reverse proxy, placed in front of the endpoint, that doesn't request one. For the plugin's server, headers or OAuth then handle authentication. The workaround is needed because Claude Desktop on 3P never offers its TLS client certificate, the credential used in mutual TLS, to those two types of endpoint.